**The Claude button in VS Code opens a fresh empty tab on every click, right? I keep expecting a pile of blank tabs.**

That was changed in Claude Code 2.1.336. In the VS Code extension, the Claude button and the status bar item were both changed to take you back to your last session tab instead of opening another empty tab.

There is still a way to get a new session from the button. When the button is on a Claude tab, it starts a new session. So the Claude button and the status bar item return you to the conversation you last had open, while the button on a Claude tab is the one that begins a new one.